**Where can I see how my Inference hooks endpoint is doing?**

*Is there any built-in monitoring for the AI security server we connected to Claude Enterprise?*

The Inference hooks settings page has an endpoint health area with five items:

* **Endpoint status** reads Healthy, Tripped, or Not enforcing, and it reads Not configured until an endpoint is saved.
* **Failures per minute** averages webhook failures over the last 2 minutes.
* **Block rate** is the share of your server's verdicts that were denials. It appears while the rollout percentage is under 100.
* **Circuit breaker tripped** gives the time of the latest trip, if any. The breaker stops enforcement after sustained failures attributable to your server.
* **Recent errors** lists the latest failures with their time, type, and category.